**Q: How does an MCP client get a client ID from an authorization server? Is there just one way?**

The Model Context Protocol (MCP) authorization specification, version 2026-07-28, supports three client registration mechanisms. With Client ID Metadata Documents, the client uses an HTTPS URL as its identifier, and that URL points to a JSON document describing the client. Under pre-registration, the client relies on static credentials, either hardcoded for that authorization server or entered by a user who registered an OAuth client themselves. Dynamic Client Registration is the OAuth 2.0 protocol from RFC7591, which lets a client obtain a client ID without user interaction. That third option is deprecated as of version 2026-07-28 and remains for backwards compatibility.